**Who decides whether one of my customers qualifies for Enterprise Frontier Safeguards, me or Anthropic?**

Both take part, in sequence. On paths where customers must be eligible for Enterprise Frontier Safeguards (EFS, in beta for customer traffic), you run the eligibility check on your own systems. You then mark the customer's user profile as eligible. A user profile is an API record that lets Anthropic distinguish one customer's or application's requests from yours and from other customers'.

Your mark isn't the final word: Anthropic approves or declines it afterward. Special cases fall under the customer eligibility rules. One exception to this flow applies when Anthropic has told you that your customers apply directly, in which case you neither check nor mark them.